Deadlines, constraints and deliberate trade-offs are usually known to the person who built an eval and invisible to an outside auditor, so an odd-looking choice in a Claude application's eval may be justified. An audit therefore avoids verdicts. It might open with "Something worth looking at is...", describe the possible impact, propose one concrete change and leave the call to the builder. Findings written this way are framed as observations and suggestions rather than grades.